How does a request with only an adjective in it become a Claude API model ID? The trait decides. A product manager who wants a "balanced" model is asking for Claude Sonnet 5.6, `claude-sonnet-5-6`. If the priority is stated as "cheap" or "fast", the match is Claude Haiku 5.5, `claude-haiku-5-5`. Wording about peak ability, either "most powerful" or "most capable model", goes to neither Opus nor Sonnet; it selects Claude Fable 5.2, whose ID is `claude-fable-5-2`.